A paralegal who recently joined an in-house team has been told that the team's Claude setup can pull together everything on file for a supplier, but nobody showed him what to type. The feature is the vendor-check skill in Anthropic's Legal Productivity Plugin, from the GitHub repository anthropics/knowledge-work-plugins. It is invoked as a slash command with the vendor's name as its argument:

```
/vendor-check [vendor name]
```

He replaces the bracketed text with the supplier he is asking about. If he types the command with nothing after it, the skill tells Claude to prompt him to specify which vendor to check. The vendor name is the starting point for the skill's searches of connected systems for existing agreements.